An outsourced bookkeeper handles paperwork for a window-cleaning company. Today's pile holds a supplier's bill, a customer's payment, a quote to send, and a request to charge one office building the same amount every month. The Intuit Accountant Suite connector, built for firms working on QuickBooks client books in Claude, handles each item. On the recording side, it covers bills, expenses, payments, deposits, transfers and adjusting journal entries. On the billing side, it can create, update, send and duplicate invoices and estimates, and it can set up recurring invoices. So the bookkeeper can record the bill and the payment, create and send the quote as an estimate, and set up a recurring invoice for the office building. She chooses which of these actions Claude takes on its own and which need her approval.